An administrator who reaches Claude through AWS or Google Cloud can still check which rate limits a workspace has. On Claude Platform on AWS, the call uses an AWS regional host with SigV4-signed credentials. On Google Cloud (Anthropic managed), it uses the `claude.googleapis.com` host with a token printed by `gcloud`. The base URL and the authentication differ by platform, but both URLs end in `/v1/organizations/workspaces/{workspace_id}/rate_limits`. That `GET` operation is the Claude API's List Workspace Rate Limits endpoint.